**Q: We set lifecycle stage and lead source by hand for every contact. I assume the `crm-autopilot` skill in Anthropic's Small Business plugin will update those too as it logs things?**

No. The skill's HubSpot field reference limits contact writes to four properties: `email`, `firstname`, `lastname` and `company`. It is told not to write any other contact property. Three fields are singled out as ones it must never overwrite: owner, lifecycle stage and lead source. The reference calls these user-managed fields, so they remain yours to set. Under those instructions, a lifecycle stage or lead source that you entered by hand stays as it is when `crm-autopilot` works on that contact.